In Java, a Messages API request to Claude Opus 5.6 is put together with a builder: chain the model, the token limit and a user message, then call `build()`. Passing the result to the client returns a message whose `content()` method gives Claude's answer.

```java
var client = AnthropicOkHttpClient.fromEnv();
var params = MessageCreateParams.builder()
    .model(Model.CLAUDE_OPUS_5_6)
    .maxTokens(1024)
    .addUserMessage("Write a short welcome email")
    .build();
var message = client.messages().create(params);
IO.println(message.content());
```

The classes in this excerpt belong to the Anthropic Java SDK on Maven Central, declared as `implementation("com.anthropic:anthropic-java:3.27.0")`.